During a code review, Hana notices that a teammate has placed both Zoom credentials in the configuration that ships with their macOS fitness-class app. She wonders whether the second one belongs there at all.

It does not. The macOS Video SDK reference in the partner-built Zoom plugin, part of the GitHub repository anthropics/knowledge-work-plugins, marks `ZOOM_VIDEO_SDK_SECRET` as "Yes (server only)" in its Required column. The project needs the variable, but its place is the server. Its purpose is JWT signing for the Video SDK token, and the reference describes that token, `VIDEO_SDK_TOKEN`, as server-generated.

Hana asks her teammate to move `ZOOM_VIDEO_SDK_SECRET` out of the desktop app's settings and into the backend's. The value itself is found under Zoom Marketplace -> Video SDK app -> App Credentials, the same place as `ZOOM_VIDEO_SDK_KEY`.